# Worked example: is RULE-017 tested?

In the code-modernization plugin for Claude Code, business rules carry ids such as `RULE-017`. For a rewrite or a reimagine, the `modernize-verify` command checks which rules the tests name by running a script, where `$system` is the system's name:

```
python3 "${CLAUDE_PLUGIN_ROOT}/scripts/trace_rules.py" $system --module <module>
```

On this first pass no test has been re-run, so even a rule that a test names reads "named, not run". Once the suite has been run again from clean, the command repeats the call with `--results <the module's result folder>` added.

Suppose the second call looks for `RULE-017`. The outcome depends on where the id appears:

| Where the id appears | Status |
|---|---|
| In the name of a passing test or of its class, as `RULE-017` or `rule017` | Tested |
| On a test-file line not marked skipped or pending, and that file's class passed | Tested |
| Only in a skipped, pending or failing test | "named, not run" |
| Only in the notes | "claimed" |

The last two rows do not count as tested, because a rule needs a test that both ran and passed behind it. Claude is told to read these gaps and not to fix them during verification.

The kind of result file matters here as well. If the suite left only a raw log captured with `tee`, that log supplies counts and cannot show that the test for `RULE-017` ran. JUnit-style XML lists every test, so the command keeps it whenever the runner can produce it: Maven writes `target/surefire-reports`, and other stacks use `pytest --junitxml=<file>`, `dotnet test --logger "junit;LogFilePath=<file>"` or `trx`, `jest-junit`, or `gotestsum --junitfile <file>`. The raw output is saved either way.